The open Agent Skills specification defines three optional folders that a skill can contain beyond its required SKILL.md file. The `scripts/` folder holds executable code. The `references/` folder holds documentation that the agent loads on demand. The `assets/` folder holds templates and other resources. Anthropic's January 22, 2026 article on Agent Skills lists these folders and points to the specification for the complete format.